Staff at a games studio keep asking the help desk which word to type in Slack to reach a particular agent. The help-desk technician generates a cheat sheet by script, and it prints "not on Slack" for the agent people use most.

His script reads `slack_alias` from `ccr_agent_created` activities, which the Claude API's compliance activity feed (`GET /v1/compliance/activities`) records when a Claude Code agent is created. The field is the Slack trigger word that routes mentions to the agent, and empty differs from missing. An empty value means the agent responds to bare "@Claude" mentions, while the field is omitted when the agent is not addressable from Slack. His Python truthiness check merged the two cases:

```python
alias = activity.get("slack_alias")
if alias is None:
    entry = "no Slack alias recorded"
elif alias == "":
    entry = "bare @Claude mention"
else:
    entry = alias
```